The quickest check on whether an agent's system prompt and chosen tools lead to the behavior you expect is a test session run right after configuration. For Claude Managed Agents (beta), you can open such a session, send the agent messages and follow the stream of events while staying on the same page. The Claude Console feature that does this is its inline session runner.